**Payroll sheet of the close packet**

The Payroll sheet is Sheet 4 of the close packet workbook from the month-end-prep skill in Anthropic's small-business plugin, and it exists only when a payroll connector is connected. It sets payroll totals beside what the ledger recorded, with one row per payroll run plus a contractor row and a total row. The connector fields map to columns as follows:

- Gross pay: `totals.gross_pay`
- Employer taxes: `totals.employer_taxes`
- Employee taxes: `totals.employee_taxes`
- Net pay: `totals.net_pay`, except that the contractor row uses `total.wages`